**Moving off the direct Claude API: is OpenTelemetry coverage smaller?**

*We trace plain requests and Managed Agents sessions on the Claude API today. Management wants us on AWS or Google Cloud, and I've always assumed cloud versions support less. What do we lose?*

In terms of which APIs have OpenTelemetry support, nothing, if you pick the right offering. Claude Platform on AWS and Claude Models on Google Cloud (Anthropic managed) match the Claude API: the Messages API and Managed Agents are both "Available", each on all models. Check the exact product name before you commit, though. Amazon Bedrock, Amazon Bedrock (bedrock-runtime), and Claude Models on Google Cloud (Google managed) sit on those same clouds but list OpenTelemetry for the Messages API without Managed Agents.